Priya, a data engineer, wants to ship a long cleanup program along with her instructions for Claude. Her worry is that Claude would have to read every line of it before each run, using up room in the conversation.

For code placed in a skill's `scripts/` directory, the skill-creator guide in the plugin-dev plugin (anthropics/claude-plugins-official) lists three benefits. Bundled scripts are token efficient, they are deterministic, and they may be executed without being loaded into context. Her program can therefore run without its text entering the context window.

The guide attaches a caveat: Claude may still need to read a script for patching or for environment-specific adjustments. If Priya's program needs a fix, or has to be adapted to a different machine setup, Claude may have to load it after all.